Picture two developers working with Claude Opus 4.1 or Claude Sonnet 4.5 on November 14, 2025. The first needed the inputs that Claude passed to a tool to be validated, and the second needed Claude's response itself to arrive as structured data. Anthropic's beta release that day had an answer for each: strict tool use for the first developer and JSON outputs for the second. Both modes belonged to structured outputs on the Claude API, turned on by the `structured-outputs-2025-11-13` beta header.